**Keeping a quiet customer from becoming a no-bid**

A customer who goes silent should not turn into a no-bid without anyone deciding so. To prevent that, version 7 of the intake form contract in Anthropic's claude-for-manufacturing plugin answers two questions with two fields. Whether the inquiry is open, stale because it is waiting on the customer, or superseded by a revision is held in `inquiry_state`. Whether a human has made a ruling is held in `bid_decision_state`. The form carrying both is produced by the `customer-inquiry-intake` skill and read by the `quote-build` skill.